**US regional routing for Claude Opus 4.6 in Go**

In Go, routing a Claude request through the US regional endpoint of Amazon Bedrock (`bedrock-runtime`) is a matter of the `Model` field in `anthropic.MessageNewParams`, with the request sent to a region that `us.` covers, such as `us-west-2`. Authentication comes from the default AWS credential provider chain, which the client uses when given `bedrock.WithLoadDefaultConfig`:

```go
import (
	"context"

	"github.com/anthropics/anthropic-sdk-go"
	"github.com/anthropics/anthropic-sdk-go/bedrock"
)
// ...
	client := anthropic.NewClient(bedrock.WithLoadDefaultConfig(context.Background()))

	message, _ := client.Messages.New(context.Background(), anthropic.MessageNewParams{
		Model:     "us.anthropic.claude-opus-4-6-v1",
		MaxTokens: 256,
		Messages: []anthropic.MessageParam{
			anthropic.NewUserMessage(anthropic.NewTextBlock("What is a goroutine?")),
		},
	})
```

Claude Opus 4.6 needs an SDK version from before API version `2026-10-21`, because Bedrock requests carrying that version to models numbered 4.6 or lower can fail with a 400 error.